**What is Pacific Community Ventures? Is it a bank?**

Pacific Community Ventures (PCV) is a community development financial institution, or CDFI, based in the Bay Area. It does lend money, but it is a mission-driven lender: it backs small business owners whom traditional banks overlook, with the aim of creating good jobs. Lending is at the core of what it does, according to Chief Data Officer Sachi Shenoy. PCV also does research and data work, and that side of the organization reaches nationally, beyond its Bay Area base.